**Q: How does a math plan from the `k12-lesson-differentiation` skill tell me which students go in which group?**

Through a short Flexible Grouping part with three pieces, as outlined in the skill's math reference in anthropics/k12-teacher-skills. First comes one bullet per tier, at most 15 words each, giving the placement signal for that tier.

Next is one sentence stating the evidence basis, such as "Placed based on prior exit ticket on [standard]" or, lacking data, "Default profile applied — no diagnostic data available".

It ends with the note "Groups are revisable — revisit after the formative check." The placements are meant to be reconsidered once the lesson's check produces new evidence.